**The deny form of `PermissionResult` (TypeScript Agent SDK)**

The deny form of `PermissionResult` refuses a tool call when a `canUseTool` permission callback returns it in the TypeScript Agent SDK (`@anthropic-ai/claude-agent-sdk`). It has two required fields, `behavior: "deny"` and a string `message`. The boolean `interrupt`, the string `toolUseID` and `decisionClassification` may be added or left out.

```typescript
{
  behavior: "deny";
  message: string;
  interrupt?: boolean;
  toolUseID?: string;
  decisionClassification?: PermissionDecisionClassification;
}
```